Guided summarization is the technique that the Claude Cookbook guide "Summarization with Claude" (August 2024) recommends for domain-specific documents, meaning documents that belong to a specialized field. Legal documents, the guide's focus, are its example of such material. In the guide's recorded evaluation of Claude 3.5 Sonnet and Claude 3 Haiku, a prompt named `guided_legal_summary` was tested beside two others, `basic_summarize` and `summarize_long_document`.